**How do I add a certificate to a tunnel and check which certificates it has? Anthropic Python SDK.**

Certificates are a sub-resource of beta tunnels, reached at `client.beta.tunnels.certificates`. Add one with `client.beta.tunnels.certificates.create(tunnel_id, **params)`, which sends POST /v1/tunnels/{tunnel_id}/certificates and returns a `BetaTunnelCertificate`. To check what a tunnel has, call `client.beta.tunnels.certificates.list(tunnel_id, **params)`. It uses the same path, /v1/tunnels/{tunnel_id}/certificates, with GET, and returns a `SyncPageCursor[BetaTunnelCertificate]`. The tunnel's ID is the first argument in both calls.

```python
cert = client.beta.tunnels.certificates.create(tunnel_id, **params)
certs = client.beta.tunnels.certificates.list(tunnel_id)
```